**The agent runs fine on my laptop, so I figured I could run the evals there too. Good enough?**

Not beyond a demo. Anthropic's article "Don't let infrastructure slow down your agent build" notes that an agent's first version usually runs on an engineer's laptop, but the numbers climb quickly: for its hypothetical invoice agent, 100 test cases with five trials each is already 500 runs. Without a shared agent runtime, a common place that runs the agent at scale, the article lists four problems. A few hundred runs in sequence are too slow. State is hard to maintain between errors. Nobody else can reproduce the result. And the score means less, because the environment you tested is not the one you deploy.